A forum post lists half a dozen tricks for faster model replies, and the maker of a chess-coaching app on the Claude API cannot tell which ones suit his product or what each might damage.

The claude-api skill calls such a change a lever, and its `latency-optimize` workflow keeps a reference for them in `shared/latency-optimization/levers.md`. Each lever has its own heading there, covering what the lever is, when it suits, what it risks and which docs page to fetch. When he asks `/claude-api latency-optimize` about one idea, Claude reads that lever's heading at the point it is needed.

The fetch step matters: availability, parameters, headers, limits and prices come from a page fetched in the session, and that page wins over the guide. A lever counts as a win only after his eval shows quality held and a measurement shows the wait fell on his workload.